**What is the Crunchbase thing in the Claude marketplace?**

It is Crunchbase MCP, a listing from Crunchbase, found at claude.com/marketplace/plugins/crunchbase-mcp. An MCP server supplies tools that an AI tool or agent can call, and this one brings private market data and predictive signals into the AI tools and agents you already use. The listing describes access to three kinds of material: company data, market signals and forward-looking predictions. According to the listing, these serve for researching organizations, comparing performance and uncovering emerging trends, with the aim of making faster and more informed business decisions. Crunchbase sums it up as "Trusted private market intelligence, right inside your conversation."